A developer who needs to authenticate to the API, send basic requests to Claude through Amazon Bedrock, manage a conversation, set system prompts, or generate structured output will find those subjects grouped together across 9 lessons. They belong to the Claude Academy course "Claude with Amazon Bedrock", in the module named "Working with the API".